# Five mistaken beliefs about progress updates on Claude Platform

The corrections below apply to the Messages API on supported models such as Claude Fable 5.2 and Claude Opus 5.6, with `thinking.display` set to `"updates"` and the `thinking-display-updates-2026-08-18` beta on each request. The display setting is in beta.

**"They are a view into Claude's reasoning."** A progress update is a short note written between tool calls for the person watching. It reports what Claude found and its next step, and it is not reasoning. Its job is to serve as a status line so that a long task doesn't seem stuck.

**"They can deliver a code snippet midway through a task."** When people need exact text partway through, such as code, give Claude a custom tool that sends a message. The visible text of an update is a summary.

**"If the notes vanished after a model switch, there's no way to show them."** Notes between tool calls that stopped appearing as text after a change of model are one of the cases that the feature serves. Turn on the `"updates"` display value and show the thinking blocks that have text.

**"Once displayed, the thinking blocks can be thrown away."** The request that returns a `tool_result` needs Claude's previous response in the assistant message, complete, with every thinking block that it contained.

**"Zero data retention covers them with no conditions."** Progress updates are eligible for zero data retention (ZDR), but restrictions apply to Covered Models.